The `list` subcommand of the `matter-workspace` skill in Anthropic's litigation-legal plugin shows which matters exist, and it needs no slug:

```
/litigation-legal:matter-workspace list
```

The skill tells Claude to enumerate the files matching `~/.claude/plugins/config/claude-for-legal/litigation-legal/matters/*/matter.md`, one per matter folder, and print a table. That table gives each matter's status and marks the matter that is currently active.